**The mcp-builder skill's Node/TypeScript guide for SDK v2**

The Node/TypeScript MCP Server Implementation Guide (SDK v2) is a reference file in the mcp-builder skill, part of Anthropic's anthropics/skills GitHub repository. It explains how to build Model Context Protocol (MCP) servers with v2 of the MCP TypeScript SDK, published as `@modelcontextprotocol/server`, which the guide describes as the current stable release. It also covers the case of an existing project that depends on the v1 package, `@modelcontextprotocol/sdk`: such a project should either follow the skill's v1 guide or be migrated to v2 first.